Four tools make up the published tool list of one HR connector on the Claude Marketplace: `ZohoMCP_executeTool`, `ZohoMCP_getFeatures`, `ZohoMCP_getSchema` and `ZohoMCP_listTools`. None of these names mentions attendance, leave or timesheets, although the connector's listing says it can manage those areas along with employee records and HR-related information. The connector that exposes this set of four is the Zoho People MCP connector.